**Q: Can my chat bridge let me approve Claude's tool use remotely? And is setting the permission key to `false` a safe way to switch that off?**

A Claude Code channel (research preview) with a trusted sender path can opt in to permission relay, in which Claude Code forwards tool approval prompts to the channel so you can approve or deny them remotely. Declare it in the MCP `Server` constructor:

```ts
capabilities: {
  experimental: {
    'claude/channel': {},
    'claude/channel/permission': {},
  },
}
```

The `claude/channel/permission` key is optional and takes an object or `false`. To opt out, omit it or set it to `false`. Check the version, though: before v2.1.234, Claude Code treated `false` as declared, so on those older versions `false` doesn't opt you out. Omitting the key avoids that problem.